Two identical pallets of printer paper arrived at a school district's supply office. One teacher had asked for one. The ordering agent's Node process had run out of memory halfway through placing the order and was restarted automatically.

The client is built on the reference custom tool loop for Claude Managed Agents in TypeScript. Custom tools are the ones that the client's own code executes, through a `callTool` function that the developer writes. When the process dies while such a tool is running, the restarted loop runs that tool again. A tool that places an order on every invocation therefore places a second one.

Every custom tool used with this loop should be safe to repeat. In the supply office's case, the ordering tool can first look in the district's purchasing system for an order matching the same request, and report that order rather than create another.